The systems lead at a holding company oversees a dozen subsidiaries, each set up as a Zoom sub account with its own phone system. He wants one integration that can both inspect and change telephone setup across all of them.

The permission for that is `phone:master`, one of Zoom's classic OAuth scopes. According to the scopes reference bundled with the Zoom plugin for Claude (`partner-built/zoom-plugin` in anthropics/knowledge-work-plugins), its description is "View and manage all sub accounts' Zoom Phone information".

It suits his case because it names all sub accounts and because its long list of associated Zoom Phone APIs mixes reading and writing. Read operations include "List phone users" and "Get phone account settings". Write operations include "Update phone account settings", "Create a call queue" and "Delete a device". The plugin's `/setup-zoom-oauth` workflow is for choosing the auth model, scopes and redirect flow for a Zoom app.